Planning to let Claude keep working during slow tool calls means sorting the agent's other features into two groups first. In the group with limits are server-side fallback, programmatic tool calling, the MCP connector, server tools and the `thread` field. In the unavailable group are compaction on demand and batch processing, where running results and late results aren't an option. The grouping applies to async tools on the Claude Messages API, supported on Claude Opus 4.8 and newer models.